Lars changed what his weather server's forecast tool returns but forgot to update the shape it declares. His chatbot usually lets Claude retry after a failed lookup, yet now it prints an error and drops the question.

This is expected with the Python MCP (Model Context Protocol) SDK, 2.4.0 or higher. `call_tool` validates each result against the tool's declared output schema, and on a mismatch it raises an error that is not an `MCPError`. In the Python client from the MCP client tutorial (2026-07-28 version), `process_query` catches only `MCPError` around the call, so Claude never receives this failure as a tool result. The query ends, and the chat loop shows the error to the user. Lars has to bring the result and the schema back into agreement.

```python
try:
    response = await self.process_query(query)
    print("\n" + response)
except Exception as e:
    del self.messages[history_length:]
    print(f"\nError: {str(e)}")
```